Build engineer Kofi approved a prompt for `~/Exports`, yet his sandboxed packaging script in Claude Code still couldn't write there. The rule that triggered the prompt was in the repository's `.claude/settings.json`.

That rule is a `sandbox.filesystem.ask` entry (Claude Code v2.1.354 or later), a path that sandboxed commands use only after approval. What the approval grants depends on where the entry lives. In project or local settings, it restores only the access that commands would have without the entry. In user settings, managed settings or `--settings`, it allows reads, plus writes as `sandbox.filesystem.allowWrite` would. Kofi moves the entry to `~/.claude/settings.json`:

```json
{
  "sandbox": {
    "filesystem": {
      "ask": ["~/Exports"]
    }
  }
}
```

Approval never lifts a deny. Access blocked by `denyRead` or `denyWrite` entries, or by `Read` or `Edit` deny rules, remains blocked after he says yes.